# Which lever reaches which target?

Operators of Claude Managed Agents (beta) can change an agent definition, a session or a single thread, and each change has a different reach. The table applies to agents of the `multiagent_20261001` type (not offered on Amazon Bedrock). A *workflow run* is the server's background execution of a program that the agent wrote to run many agents.

| You want to | Act on | Do this |
| --- | --- | --- |
| Prevent runs in future sessions | Agent | Update `workflows` to `{"type": "disabled"}` |
| Allow runs again | Agent | Send an update that enables `workflows` |
| Cap spend, runs included | Session | Set a budget when creating it |
| Resume runs the budget paused | Session | Raise or remove the budget |
| Inspect or halt one agent's work | Thread | Read its events, or interrupt it |
| Clear a 400 error caused by a tool name | Agent | Send `tools` without the `ant__` name |

Several rows carry limits.

**Agent edits stop at existing sessions.** A session holds the copy of the setting it took at creation.

**`null` is not an off switch.** For `workflows` and for `subagents`, it restores the default, which is enabled. A disabled setting stays disabled until an update changes that.

**Budgets cannot be retrofitted.** A session created without one cannot get one. The amount is in cents ("500" is $5), and a run that an interrupt also paused does not resume just because the budget went up.

**Threads are per agent.** Each session thread has its own event stream. Threads can also be listed and archived, and tool permissions can be handled across them.

**The reserved prefix blocks sessions too.** A custom tool starting with `ant__` on the session's agent, or on any agent in either `predefined_agents` list, gets a new session refused. The rename or removal can share an update with enabling workflows.